**Can I keep matching on error text after switching my OpenAI client to Claude?**

*Our retry wrapper looks for certain phrases in OpenAI error messages and decides what to do from those. Since Anthropic's endpoint is compatible, I figured the wording would be identical.*

The format carries over, but the wording does not. The Claude API's OpenAI SDK compatibility layer, which handles requests from official OpenAI SDKs, returns errors in formats consistent with the OpenAI API. The detailed messages inside those errors are not equivalent to OpenAI's, so phrase matching written for OpenAI is unreliable here. Use the message text for logging and debugging only, and take it out of your wrapper's decision logic.